# Design note: release controls for a plugin used in claude.ai and Claude Code

**Situation.** Our organization is on a Team plan. We built a plugin, keep it in a Git repository laid out as a marketplace (a repository whose `.claude-plugin/marketplace.json` lists the plugin), and deliver it through organization settings on claude.ai and through Claude Code managed settings. This note records which control answers which question.

**Which code do claude.ai members run?** The version that was on the default branch when the marketplace last synced. Organization sync reads that branch, and a change isn't with members until a sync has taken place. We therefore treat the default branch as releasable and keep unfinished work elsewhere.

**How do we deliver on demand?** An Owner selects **Re-sync** for the marketplace in organization settings. It syncs straight away, and members receive the default branch's current version with no need for another push. We use it when a fix is already merged and people need it now.

**How does Claude Code recognize a new release?** Our `plugin.json` sets `version`, and Claude Code compares that field to determine whether a plugin it has installed has an update. Raising `version` is therefore a required item on the checklist for every release, however small.

**Who gets the plugin on claude.ai?** Administrators decide through availability, for example **Installed by default** or **Required**. It can be set for the whole organization or for user groups, so the support team and the finance team don't have to be treated alike. Administrators also control what members may add themselves.